`inference_geo: "us"` and US Data Zone Standard are equivalent ways to request US-only Claude inference, each priced at 1.1x standard. The first is a parameter value on the Claude API for Claude 4.6 and later models:

```
inference_geo: "us"
```

The second is a deployment type for Claude in Microsoft Foundry deployments hosted on Azure, and it keeps inference within the United States. On the Claude API, global routing is the default and is billed at standard pricing with no multiplier.